**We have a dozen services calling Claude in different ways. Must each one be instrumented to get OpenTelemetry traces?**

*Some use the Anthropic SDK, some don't, and I dread editing them all.*

API tracing fits this case, because it covers any client, including the OpenAI SDK. Its setup is a destination that you add in the Claude Console or with the Admin API, whereas SDK tracing is configured in code. The Admin permission is required, so someone who holds it has to do the work. Check your platform first: API tracing is supported on the Claude API, Claude Platform on AWS, and Claude Models on Google Cloud (Anthropic managed). It won't capture client tools run by the tool runner, which need SDK tracing.